**Looking for an `advisor_redacted_result` block and never finding one**

*I loop over `response.content` checking whether a block's type is `advisor_redacted_result`. It never matches. What am I missing?*

You're checking one level too high. The Claude API advisor tool (beta) always returns a block of type `advisor_tool_result`. The variation sits in that block's `content`, a discriminated union whose type depends on the advisor model and the outcome: `advisor_result` (plaintext), `advisor_redacted_result` (encrypted) or `advisor_tool_result_error` (failed consultation). Use the block type only to find the block, then switch on the content type. In Python:

```python
for block in response.content:
    if block.type == "advisor_tool_result":
        kind = block.content.type
        if kind == "advisor_result":
            print(block.content.text)
        elif kind == "advisor_redacted_result":
            pass  # encrypted_content: replay only
        elif kind == "advisor_tool_result_error":
            print(block.content.error_code)
```